**Review flagged agent** is the control in the email about an agent that risk detection has flagged in Claude Managed Agents. Clicking it opens that agent's findings, which are arranged in groups by session. The **Risk detection** page offers a second route to the same findings: an administrator selects the risk there instead of starting from the email.